Claude for Manufacturing's exact-title lookup for live dashboards fails when someone renames the dashboard artifact. If the URL stored on the Open work page is also lost, the next run finds nothing and creates a second dashboard. The plugin's rules tell the skill to disclose this whenever it creates a dashboard on a run other than the first, with wording such as: *"No dashboard titled 'Fairview: Operations Command Center' was found, so a new one was created. If you renamed the old one, its history is still there; rename it back and delete this one."*